A block that one admin places on a host in a Claude Tag Bundle isn't protected by who created it. Unless the entry is read-only, another person with the right key can remove it through the beta Claude Tag API, and that person can also open new hosts to Claude. Claude Enterprise organizations, the only ones with this API, should therefore restrict distribution of the key that grants this power: an Enterprise Admin API key carrying the `write:claude_tag` scope.